**Design note: replacing a `read:org_audit` key under Centralized Management**

*Context.* Our parent organization is enrolled in Centralized Management and includes a Claude Enterprise organization, which allows us to create Admin API keys that work across all organizations under the parent. An existing integration uses a key with the `read:org_audit` scope, and we plan to replace that key.

*Scope mapping.* A replacement created under Centralized Management uses four scopes in place of `read:org_audit`:

- `read:compliance_activities`
- `read:compliance_user_data`
- `read:compliance_org_data`
- `read:rbac_groups`

*Additional keys.* The integration also reads members, invites and custom roles. For those reads we need a `read:members` key in each organization as well, so the integration will hold one parent-level key plus a key per organization.

*Where and who.* The parent-level key is created at https://admin.claude.com/api-keys, the API keys page found under **Identity and access** on admin.claude.com. Keys of this type are deleted on that page too. The role requirement follows the scopes: a parent organization admin can create a key that has group scopes only, but this one includes Compliance API scopes, so the parent organization owner has to create it.

*Verification.* We will exercise each endpoint that the integration calls before deleting the old key. A key that lacks a required scope gets `403 Forbidden`, and the error text lists the scopes the endpoint would accept. That message tells us which scope we overlooked.